Each new certificate authority (CA) that you add to a Claude Enterprise MCP tunnel occupies one of two available places. An engineer who issues server certificates for a further install should therefore look first for a CA made earlier for the same purpose. When that CA is still active on the tunnel, there is no CA to create and none to add with an Owner. The existing `ca.crt` is used again. This holds for a CA that you created for the "Your own server certificate" option.